**Steadybit connector: can Claude write a chaos experiment from plain English, or only run existing ones?**

It can do both. Through the Steadybit connector, Claude can draft a new experiment from a plain-language description of what you want to test. If your team already has designs in Steadybit, Claude can search them and read them. A third route is templates: Claude can create experiments from your own templates. Once an experiment exists, Claude can start a run, and it can also cancel one. Starting an experiment is marked destructive in the connector, so Claude asks before injecting a fault.